**Readiness on my self-hosted Claude Managed Agents Compose stack says `not_ready` with `database` failed. Is that always a bad password?**

A wrong password is one possibility among several. A `database` check in the `failed` state means one of two things: the database rejected the server's login, with a wrong password as an example, or a connection to the database that was already open broke. The server log tells you which happened:

```bash
docker compose logs -f cma-server
```

Look there for a rejected login or a broken connection. Should the log show neither, check that the server can reach the database at all. In the Docker Compose stack for self-hosted Claude Managed Agents, that database is PostgreSQL.